**Q: In the eval-audit-and-sweep plots, the lines run through effort levels. So a model with no effort setting just shows up as loose points, and repeated trials get averaged? Checking I've understood.**

Correct on both counts. In the sweep plots described by Anthropic's eval-audit-and-sweep skill, a model without an effort axis appears as standalone points, one per thinking state, with its own legend entries. That model is Haiku, listed as `claude-haiku-4-5` in the skill's early 2026 grid. The plots show the mean across trials, and error bars are left off unless the user asks for them. Claude is also told to drop redundant baseline cells, such as a model's "no thinking, no effort" point when its full effort line is already plotted.